A firewall or endpoint rule that permits SSH only for `Claude.exe` can break Claude Desktop's SSH connections from Windows in third-party (3P) deployments. Since v4.16336.0, released on 2026-11-03, OpenSSH is the default there, and a different program makes the connection. No rescue comes from the built-in SSH library when that program launches but is cut off from the network: the connection simply fails. The program to add to per-program rules is `ssh.exe`.